An angel investor is reviewing a pitch from a team building an app-creation tool. The deck projects fast early revenue and much cheaper development for users, and she wants a benchmark for whether anything like that has happened before.

StackBlitz supplies one. Anthropic's article "Building AI agents for startups," dated November 3, 2025, said StackBlitz went from zero to $4M ARR (annual recurring revenue) in just 4 weeks after integrating Claude into its product Bolt. The article also reported that users saw a 99% reduction in application development costs while maintaining production-ready quality. Anthropic presents StackBlitz as evidence in its discussion of the speed versus quality tradeoff, where it argues that AI agents maintain high standards while dramatically accelerating execution speed. The investor notes the figures as Anthropic's reported results for StackBlitz specifically.